`builtinBrowserEnabled` keeps Claude Desktop's built-in browser on in a temporary profile, the one deployed with `bootstrapEnabled` set to `false` during a bootstrap outage. Set it to `true` if you turned the browser on in the Enterprise Admin Console. Also copy the console's **Browser site permissions** into the profile keys that restrict which sites Claude can open. Without that copy, Claude can open sites that you block in the console.